The Euromonitor Passport connector for Claude provides two tools. One is named `passport_ai_suggested_questions` and the other is named `passport_ai_summary`. Both appear under the Tools heading of the connector's listing in the Claude marketplace, which describes the connector as bringing Euromonitor International's global market intelligence into Claude.